Claude Sonnet 4.6's scheduled exit from the model selector on December 8, 2026 came with a warning from Anthropic. Its November 24, 2026 changelog entry, which applied to Free, Pro, Max, and Ultra plans, said that some chats, tasks, and scheduled tasks would not switch models on their own. Anthropic told users to pick Claude Sonnet 5.5 in each one before December 8.